The use-case-triage skill in the ai-governance-legal plugin (anthropics/claude-for-legal) has a rule for gaps in a team's playbook, meaning the positions recorded in its practice profile. If an AI use case turns on a criterion the playbook does not define, Claude is told to ask the user: "Your playbook doesn't cover [specific question]. What's your default position? I'll add it to `~/.claude/plugins/config/claude-for-legal/ai-governance-legal/CLAUDE.md` so the next triage is consistent."